**The `serverCard` field in the MCP Inspector catalog**

`serverCard` is a field in the MCP Inspector's catalog, the file holding its server list. It records where a Server Card came from so the card can be found again, and it is the one card-specific thing kept after an import in the web client (2.21.0 and later). The server itself is saved as an ordinary Streamable HTTP or SSE entry with its URL and headers. The Inspector never stores the card.